A computer science student on a summer internship has been told to look something up in Zoom's iPhone reference material. Faced with hundreds of pages, he has no idea where to begin reading.

The iOS Reference Map in the Zoom plugin, a partner-built Claude plugin in the anthropics/knowledge-work-plugins GitHub repository, narrows the starting points. It records 643 captured API reference pages for the Zoom Meeting SDK on iOS and lists seven key entry pages among that reference:

- `annotated.md`
- `classes.md`
- `files.md`
- `hierarchy.md`
- `functions*`
- `globals*`
- `pages.md`

Five entries are single file names ending in `.md`. The other two, `functions*` and `globals*`, are written with a trailing asterisk. The intern can start from these seven entries instead of opening pages at random. The online API reference that the map cites is https://marketplacefront.zoom.us/sdk/meeting/ios/annotated.html.